On rotation day, Olumide from the security operations team replaced the API key file mounted into the Claude apps gateway. The running gateway carried on with the old credential, and he suspected a broken mount.

The mount is probably fine. The gateway reads the keys, tokens and key files given in an upstream's `auth` block at startup, an upstream being an entry under `upstreams` in `gateway.yaml` that says where inference goes. After rotating any of those credentials, he has to restart the gateway so it loads the new value.

One credential behaves differently. `identity_token_file`, the mounted token file used for Workload Identity Federation on a `provider: anthropic` upstream, can receive a new token that takes effect with no restart. Olumide updates his runbook accordingly: restart after changing `api_key`, `oauth_token` or a key file, and skip the restart for a fresh token in `identity_token_file`.